google-docs-api-read-planning is a skill in Google Docs Skills - Automations.app, a plugin that Automations.app makes and lists in the Claude marketplace. Its listed purpose is to plan or debug authorized reads through the Google Docs API. Three topics are named as part of that work: tab traversal, suggestions view and export boundaries. The plugin's summary describes this area as read-only Docs API planning.